An IT administrator at an architecture firm is rolling out a project-files MCP server to 200 staff. The server lives on the private network behind a tunnel and uses OAuth. She would like everyone connected automatically on launch day, with no login step.

That isn't available for a server reached through an MCP tunnel in Claude Enterprise. Auto-connect with Enterprise Managed Auth doesn't work through a tunnel, so each member signs in to the MCP server with OAuth individually.

Her rollout plan should include that step: the launch announcement tells every staff member to complete their own sign-in to the project-files server. If the tunnel also carries a route for the OAuth authorization server, that route counts toward the tunnel's maximum of 100 routes.